**Same background work, different place depending on app version**

Two Claude Enterprise colleagues on different versions of one desktop app can produce differently shaped Compliance API data. On the older version, some of the app's background work shows up as additional messages within the conversation transcript. The local session list can also hold standalone sessions for such work, for example naming the conversation, and on newer versions these cover the reviewer and delegation tracks. The extra entries and messages are expected behavior of Claude Science.